Years of editor habits make Yuki press the wrong keys in Claude Code's terminal interface. She has taped a cheat sheet to her monitor, but she would prefer the shortcuts to match what her fingers already know.

Keyboard shortcuts in the interactive CLI can be rebound in `~/.claude/keybindings.json`. There is no need to create the file by hand: running this command in a session creates or opens it.

```
/keybindings
```

Claude Code reads the file at session start and hot-reloads it when it is edited, meaning changes are picked up without a restart, so Yuki can try a binding right after saving. Before picking a key, she should check the reserved shortcuts. Because the file sits in `~/.claude/`, her bindings apply in every project on that machine.